**Preparing a data plan for an evaluation conversation**

A program team heading into an evaluation conversation can arrive with one concrete thing to track for each of its shakiest assumptions. The follow-up prompt that produces this is: "For each of the arrows you flagged as weak, give me one thing I could measure this year to know whether the assumption is holding." It goes to Claude in the chat where Claude drew the program's theory of change, the causal chain whose arrows each stand for an assumption.